**Which providers find new models automatically? Self-hosted Claude Managed Agents. Short answer please.**

Two of the five: `anthropic` and `bedrock`. When `inference.provider` has either value, the self-hosted Claude Managed Agents server looks for a model newer than its release in the provider's model list, so you usually change no settings. "Usually" matters here, because if the server doesn't find the model, saving an agent fails with `model is not supported`.

The remaining three need the model added by hand. `vertex` (Claude Models on Google Cloud (Google managed)) and `foundry` (Microsoft Foundry) take it in `model_id_overrides`, while `gateway` (a model gateway that you run) takes it in `model_map`. Restart the servers after the edit.